**Q: What do I actually have to tell the eDreams plugin to get results?**

Two things: where you want to go and when. The eDreams listing in the Claude marketplace, which covers searching for flights and hotels, puts it this way: "Just tell it where and when you want to travel, and it quickly shows the cheapest and best options so you can decide faster." So the input is your destination and timing, given in conversation, and the output the listing promises is a view of the cheapest options and the best ones. The stated purpose is a faster decision. Speed and quality of results are claims made by the eDreams listing.